Fatima is building a booking site for a climbing gym. The payment module looks finished in her editor, but the task for it still shows as open, and the checkout tests that depend on it have not started.

She is running a Claude Code agent team, an experimental feature (set `CLAUDE_CODE_EXPERIMENTAL_AGENT_TEAMS=1` to enable it) in which a lead session assigns tasks to teammates, which are independent Claude Code instances. Task status can lag: teammates sometimes fail to mark tasks as completed, and an unmarked task blocks the tasks that depend on it.

When a task appears stuck, Fatima should first check whether the work is actually done. Having confirmed that the payment module is complete, she can either update the task status manually or tell the lead to nudge the teammate:

```text
The payment module is done. Nudge its teammate to mark the task completed.
```